**Q: Total beginner here. I've got the object where Claude asks for a tool, but how do I read the arguments out of it in Python?**

That object is a `tool_use` content block, and in the Anthropic Python SDK you need three of its attributes. `.name` tells you which tool to run. `.input` holds the arguments, which you read by key. `.id` identifies this particular call, and its value goes into the `tool_use_id` field of the `tool_result` block that you send back.

For a `create_calendar_event` call with a `title` parameter:

```python
tool_use = next(block for block in response.content if block.type == "tool_use")

print(tool_use.name)          # create_calendar_event
tool_input = tool_use.input
print(tool_input["title"])    # the event title
print(tool_use.id)            # use as tool_use_id
```

This snippet takes the first such block only. When a response may hold several, loop over `response.content` and read the same attributes on each.